A publisher wants to stop embargoed manuscript titles from reaching Claude. The filter catches them in uploads, yet one slips through when Claude reads the same document with a tool.

The filter is an AI security server for Inference hooks, available to Claude Enterprise organizations: Anthropic sends it the transcript of each governed request, and it answers allow or deny. Document text can arrive in an `attachment`, `text`, or `tool_result` block, so a policy should check all three. If Claude gets only an attachment's file path, the transcript holds only the text that tools return from the file.

This Python generator covers each location, noting that a tool result keeps its text in `content`:

```python
def document_text(frame):
    for message in frame["messages"]:
        for block in message["content"]:
            if block["type"] in ("attachment", "text"):
                yield block.get("text") or ""
            elif block["type"] == "tool_result":
                yield block["content"]
```